**I want my Claude Code hook to ring a bell or pop a desktop notification, but the hook has no controlling terminal to write to. Options?**

Return the sequence through the hook's JSON output. Claude Code 2.1.141, released May 13, 2026, added a field called `terminalSequence` to hook JSON output for this purpose. It let hooks emit three kinds of signals without a controlling terminal: desktop notifications, window titles, and bells. So a hook that needs to get your attention, or to retitle the window, includes `terminalSequence` in the JSON it outputs. You need 2.1.141 or later for the field to be available.